**Q: New to Claude Code hooks. A line showed up in my conversation: `Stop hook needs quotes around a path with a space (check.py)`. Is that just a style nag, or did something break?**

Something broke: the hook's script didn't run. Claude Code shows this notification in the conversation view when all of these hold:

- The hook is an `asyncRewake` hook written in shell form.
- Its `command` has an interpreter, such as `python3`, followed by an unquoted path placeholder.
- The path that placeholder resolves to contains a space.

The text tells you where to look. It starts with the hook's event name, `Stop` in your case, and names the script in parentheses, here `check.py`. Find the hook that runs that script and wrap the path in its `command` in double quotes.